**Which Productised tools handle building products and pages?**

The Productised plugin in the Claude marketplace lists a group of tools for building and managing products and pages. Four act on products: `create_product`, `generate_product`, `clone_product` and `delete_product`. Two act on pages: `create_page` and `delete_page`. Nodes have their own pair, `add_node` and `delete_node`. The group is rounded out by `generate_plan`, `apply_theme` and `get_design_system`. The marketplace listing gives these names without parameters or per-tool descriptions, while describing the plugin overall as a way to create, edit and manage AI-powered lead magnets and outcomes directly from Claude.